# Decision guide: acting on a classifier title in Claude Approvals

Claude Approvals posts a check on GitHub pull requests that says who still has to approve. Policy files can name classifiers, and a custom one called `repo/<name>` has its definition in `.claude/classifiers/<name>/def.yml`. When a classifier is the problem, the check's title tells you what to change and where.

**Is the title "A classifier definition is not valid"?**
Repair the definition in the pull request that shows the title. The same applies to **This change breaks a policy file** when a policy file names the classifier. Read the refusal messages under **Policy files in this change**.

**Is the title "A classifier's definition cannot be used"?**
The copy to repair is the one on the default branch. To learn why Approvals refuses it, open a pull request that changes the definition, which shows the reason.

**Is the title "Cannot evaluate: classifier outside advisory"?**
This one is about placement. With a policy file in a subdirectory, some custom classifiers belong only under `advisory`. Move the classifier there.

**Is the title "A classifier reached its run limit"?**
The title can also carry the classifier's own name, for example **repo/change_risk reached its run limit**. Trigger another attempt by pushing a change to the diff or by commenting `@claude approvals rerun`. Keep in mind that a rerun can throw away all classifier results, passing ones included.

| Title mentions | Action |
| :- | :- |
| Definition is not valid | Edit the definition in this pull request |
| Definition cannot be used | Edit the definition on the default branch |
| Outside advisory | Move the classifier under `advisory` |
| Run limit | Push a change or rerun |